**Checking the new tunnel client after a Docker Compose change**

Once the containers of a Claude Enterprise MCP tunnel have been recreated on Docker Compose and the proxy's log has been checked, the tunnel client is next. Its output comes from this command:

```bash
docker compose logs tunnel-client
```

If the check fails, there is a tunnel client error to diagnose. It passes on two conditions together: the output contains no `at capacity` line, and it shows `relay authenticated`.